`read:analytics` is a conditional scope for Claude Enterprise project tagging (beta), where labels on claude.ai projects group usage and cost. An Enterprise Admin API key needs it if you plan to get project IDs from the Analytics API, and it comes in addition to the project tag scopes `read:project_tags` and `write:project_tags`. Include it when the key is created, since an Admin API key can't have a scope added afterward.